Writing to a temp folder, reopening the file, uploading it and cleaning up afterwards: a museum's audio-tour editor does all four steps just to give Claude a script that already sits in the PHP variable `$content`.

The detour through the disk is unnecessary. For content held in memory, the Anthropic PHP SDK offers `FileParam::fromString()`, which takes the content, a name for the file and a content type. Its result goes into the `file:` argument of the Files API upload call on Claude Platform.

```php
use Anthropic\Core\FileParam;

$file = $client->files->upload(
    file: FileParam::fromString($content, 'gallery_tour.txt', contentType: 'text/plain'),
);
```

Afterwards `$file->id` identifies the script for use in messages. Its sibling `FileParam::fromResource()` serves the other case, a handle opened with `fopen()`. The Files API is out of beta, so the call needs no beta header, provided the SDK is version 0.43.0 or later.